Keeping a Claude Tag credential away from a sibling path like `/v1/data-2` takes a prefix that ends in a slash: `/v1/data/`. The cost is that `/v1/data` exactly no longer matches. Dropping the slash brings in every path that begins with those characters. Every path matches when the list is empty, which is also what JSON `null` stores. None of this replaces limiting the secret at the service itself. In the beta Claude Tag API for Claude Enterprise organizations, the field is `path_prefixes`.